People who want more usage of Claude, or who want priority access when traffic is high, get both by subscribing to one of the Claude paid plans. More usage and priority during high-traffic periods are among the enhanced features that these subscriptions offer for Claude on the web, desktop, and mobile. Such a subscription improves the chat experience, and Anthropic bills Claude API usage apart from it.